"I have the question as a plain string. What do I wrap it in?" The developer asking builds a stargazing app in C# and is preparing a bulk job that has Claude describe each constellation.

For the Message Batches API in the Anthropic C# SDK, the user's turn goes inside a request's `Params`, the part that holds the message parameters. It is a `UserMessageParam` with the string in `Content`, placed in square brackets as a C# collection expression. The `Requests` list of `BatchCreateParams` takes the same bracket syntax, with target-typed `new() { ... }` entries, so the entry's type name is never spelled out:

```csharp
var batch = await client.Messages.Batches.Create(new BatchCreateParams
{
    Requests =
    [
        new()
        {
            CustomID = "orion",
            Params = new()
            {
                Model = "claude-opus-5-6",
                MaxTokens = 1024,
                Messages = [new UserMessageParam { Content = "Describe Orion for beginners." }],
            },
        },
    ],
});
```

Another constellation means another `new() { ... }` entry in `Requests`.